**Q: I've built stream consumers before, and a stale position always meant tearing down the connection and subscribing again. I assume I do that when an MCP server sends `truncated: true`?**

No. Under the MCP Events extension (SEP-3415, created 2026-10-05), the client never reconnects or resubscribes in response to `truncated: true`. That flag means the server started delivery later than the cursor you supplied (the opaque string marking your place in the event stream), so events were skipped.

The server handles the recovery. It resets to a position that it can serve from, returns that position as a fresh `cursor` alongside `truncated: true`, and continues delivering. It does this whatever caused the gap. Your client SHOULD persist the fresh cursor and then carry on with the subscription it already has.